**Q: I got a `BetaMessage` back from Claude in C# and expected `Content` to be a string. What is it really, and how do I get at a specific kind of block?**

In the Anthropic C# SDK, `BetaMessage.Content` is an `IReadOnlyList<BetaContentBlock>`. Each `BetaContentBlock` is a discriminated union: a wrapper that holds exactly one of 18 variants, such as text, thinking, tool use or compaction.

Narrow a block with a `TryPick*` method, which tells you whether the block is that variant and hands back the typed object through an `out` parameter. With `resp` as the result of `client.Beta.Messages.Create`:

```csharp
foreach (BetaContentBlock block in resp.Content)
{
    if (block.TryPickCompaction(out BetaCompactionBlock? compaction))
    {
        Console.WriteLine($"compacted: {compaction.Content is not null}");
    }
}
```

These types live in `Anthropic.Models.Beta.Messages`.